The `tres-tx-story` skill in the TRES Finance plugin for Claude Code is meant to trigger in two situations. One is when a user supplies a transaction hash and asks to "analyze", "explain", "visualize", "diagram", "show me what happened in" or "tell the story of" a transaction. The other is when a user pastes a tx hash, a long hex string starting with 0x, and asks anything about it. Its description instructs Claude: "Always use this skill for transaction hash analysis — do not attempt to answer from memory alone."